A telephony engineer at a manufacturer is building a cleanup tool that first shows every SIP phone set up in Zoom and then removes the unwanted ones. He assumes that the write permission alone is listed for both steps.

The classic scopes reference in the Zoom plugin's oauth skill (`anthropics/knowledge-work-plugins`) shows otherwise. An OAuth scope is a permission that an app requests, and three classic scopes concern SIP phones:

- `sip_phone:read:admin` views all users' SIP phone information and covers only List SIP phones.
- `sip_phone:write:admin` covers Enable SIP phone, Update SIP phone and Delete SIP phone. List SIP phones is not listed under it.
- `sip_phone:master` covers all four APIs, for sub accounts.

By these lists, his listing step matches `sip_phone:read:admin` and his removal step matches `sip_phone:write:admin`.